Treating an offering as promptable is the fallback on Claude Platform when a gap in its limit can't be closed promptly, and promptable offerings have their own requirements. Non-promptable status rests on limits that the product enforces, so a known gap calls for a repair. The guardrail that covers both the repair and the fallback is "fix gaps in the limit."